**Q: I'm nervous about deleting a background session in Claude Code agent view. It has commits in its worktree that I never pushed. Will deleting wipe them?**

Claude Code v2.1.208 added protection for this case. From that release, deleting a background session began keeping its worktree, the git working directory where the session isolated its work, together with the session row in two situations: when the worktree has commits that aren't pushed anywhere, and when another session claims it. The change replaced behavior that destroyed the commits or orphaned the worktree.

Cleanup also became more thorough in v2.1.208: deletion began removing the worktree even after the session had moved it onto a different branch. Agent view (`claude agents`) is in research preview.